The nightly job of a real-estate listing service has started authenticating to the Claude API differently, though only the SDK version changed. Its machine has workload identity federation variables set and also an active profile on disk, meaning the profile that the `active_config` file names, otherwise `default`.

The order between these two has changed. With no credential passed in code, the Python SDK v2 and TypeScript SDK v1 use the federation variables ahead of the active profile. TypeScript v0 put the active profile first, and Python v1 did so when `ANTHROPIC_CONFIG_DIR` was set or an `active_config` file existed.

To keep using the profile, the developer sets `ANTHROPIC_PROFILE` to its name. A profile named this way ranks above the federation variables. It still ranks below `ANTHROPIC_API_KEY` and `ANTHROPIC_AUTH_TOKEN`, so those must be unset for it to apply.